**Q: We have an early device idea and only want to know what comparable studies and FDA guidance exist. Can Anthropic's clinical trial protocol skill do just that part, without drafting a protocol?**

Its Research Only mode covers that case. In the clinical-trial-protocol-skill, part of the anthropics/life-sciences repository, you select "Research Only" from the main menu and provide information about your intervention, meaning the device or drug to be studied. The skill then researches similar clinical trials, FDA guidance and regulatory pathways. What you receive is a comprehensive research summary delivered as a formatted .md artifact. After that you have a choice: continue with full protocol generation, or exit and review the summary.